**Q: Vercel connector in the Claude marketplace: seven tools, right? Which ones?**

Yes, seven. The Claude marketplace listing for the Vercel connector, also called Vercel MCP and described there as Vercel's official MCP (Model Context Protocol) server, names these tools:

- `search_vercel_documentation`
- `list_projects`
- `get_project`
- `list_deployments`
- `get_deployment`
- `get_deployment_events`
- `list_teams`

Going by their names, one tool concerns documentation, two concern projects, three concern deployments and one concerns teams. The listing summarizes the connector's purpose as "Analyze, debug, and manage projects and deployments."